Finding a diagnosis code that fits both a clinical note and its level of detail depends on how the search query is written. Claude is told to combine the note's own words with the specificity it settled on earlier, so a condition judged to be unspecified is searched with "unspecified" among the terms. The query goes to the ICD-10 Codes connector's `search_codes` tool, with the code type set as follows:

```
code_type="diagnosis"
```

These instructions belong to the icd10-cm-skill in the healthcare plugin of anthropics/healthcare.